An identical `tool_addition` has no effect under the Claude API beta `inline-tools-2026-09-15`. This block defines a tool by value, meaning that the tool's name, description and `input_schema` are written out in an appended `role: "system"` message. When a tool of that name already exists, a different definition replaces it from that message on, and a matching definition leaves everything as it was. The second case makes the block safe to resend when a request is retried.